"Allow GitHub Actions to create and approve pull requests" is an optional repository Actions setting that lets the pull request review crew (`pr-review-crew`, anthropics/claude-quickstarts) open its stacked pull request of fixes. The setting is off by default, and turning it on also allows any workflow to approve pull requests. If it stays off, the crew still pushes its branch, and the crew's comment links to GitHub's form for opening the pull request.